**Q: Who is Cox Communications, and why does it show up as a Claude customer?**

A Claude customer case study dated June 29, 2026 describes Cox Communications as the largest private broadband provider in the United States. It has 15,000 employees and serves six million customers over a fiber network that reaches roughly 12 million homes and businesses. Its commercial business sells broadband, wireless and connectivity to companies of every size. Cox appears as a Claude customer because it set out to rebuild how it markets and sells, and it did that work with Claude and with Accenture, which the case study calls Cox's strategic transformation partner.